In Spring Security, a resolver supplies the algorithm that OAuth 2.0 login expects. For Sign in with Claude, a beta feature whose ID tokens Anthropic signs with ES256 by default, configure a resolver that returns ES256 as the expected algorithm. The Advanced Configuration page for OAuth 2.0 login in the Spring Security reference (https://docs.spring.io/spring-security/reference/servlet/oauth2/login/advanced.html) is the place to look for details.